A warehouse lead knows that the plant stocks hundreds of items, but a search through the connected business system returns roughly thirty and shows no warning. He asks whether the rest were lost.

The data-consolidate skill in Anthropic's Claude for Manufacturing plugin describes this behavior for Infor M3, one of the two ERP (enterprise resource planning) systems that it reads. According to the skill, an Infor M3 search stops at about 30 rows without saying so.

The skill's remedy is to pull the data in slices, and to keep pulling until one slice returns fewer rows than that. The procedure follows `shared/erp-connectors.md`, the file that also says which M3 call fills each input and what M3 does not give. The skill tells Claude to read that file before an M3 pull.